One required update and one suggested update face a Claude Opus 4.1 application that uses both the text editor tool and the code execution tool and is moving to Claude Opus 5.6. The required one concerns the text editor, since Claude Opus 5.6 accepts no version other than `text_editor_20250728`. The suggested one concerns code execution: if the application declares `code_execution_20250522`, it is worth considering an upgrade to `code_execution_20260521`.